Claude Managed Agents has beta status on Claude Platform, and its beta header is `managed-agents-2026-04-01`. Two platforms support the feature: the Claude API and Claude Platform on AWS. Support is in beta on each of them. The beta status also covers work with sessions, such as inspecting one in the Claude Console or reading its token usage.